# Practice set: route each lookup to the right Compliance API endpoints

Assume a Claude Enterprise tenant and a Compliance Access Key, with the relevant scopes, that covers the parent organization. For Enterprise customers the Compliance API extends past the Activity Feed to the user, role, and group directory, each organization's effective settings, claude.ai chats, files, and projects, and sessions from many Claude apps. Name the endpoint family for each item.

1. Groups defined in a linked Claude Console organization.
2. A file uploaded to claude.ai.
3. A Claude Code session on a laptop, run while signed in with a Claude Enterprise account.
4. A Claude Tag session started in Slack and run on a self-hosted runner pool.
5. Two Cowork sessions: one on a desktop machine, one started from claude.ai mobile.
6. A session in the new projects experience.

**Answers**

1. Directory endpoints. They span all linked organizations, claude.ai and Console alike.
2. The chat, file, and project endpoints. Like all content endpoints, they serve Claude Enterprise data only.
3. Local session endpoints, which return transcripts from users' machines captured during an Enterprise sign-in. The same family handles Claude Science, Claude for Microsoft 365, Claude in Chrome, and the Claude add-ins for Google Docs, Google Sheets, and Google Slides.
4. Remote session endpoints. Remote sessions run in Anthropic-managed cloud environments, and Claude Tag sessions may instead use a self-hosted pool.
5. One of each: the desktop session is local (if signed in with the Enterprise account), while Cowork started on claude.ai web or mobile is remote.
6. Remote session endpoints, no matter where the session runs.